**We've been leaving `version` out of our predefined subagent entries in Terraform, figuring that means "always use the newest." Is that how it works?**

It isn't. In the Anthropic Terraform provider's `anthropic_beta_agent` resource, an `agent` entry in `multiagent.multiagent_20261001.subagents.enabled.predefined_agents` with no `version` stays at the version that was latest when you added the agent. Removing `version` from an entry that had one keeps the current version too. An omitted version moves to the latest when the entry's `id` changes or when its position in the list changes. Reordering the list can therefore shift unversioned entries to newer agent versions. Both entries below omit `version`, so swapping them moves each to the latest:

```terraform
predefined_agents = [
  { agent = { id = anthropic_beta_agent.researcher.id } },
  { agent = { id = anthropic_beta_agent.reviewer.id } },
]
```